Claude Code v2.1.295 is the version boundary for how a plugin marketplace named `_internal` is handled on add. That name is invalid because each part of a plugin id (`plugin@marketplace`) must start with a letter or digit. Before v2.1.295, Claude Code reported the add as successful. From that version on it refuses the add, registers nothing, and prints a message beginning `Cannot add marketplace "_internal": Claude Code cannot install plugins from a marketplace with this name`.